A ticketing rule at a regional airline's ground-operations team starts a response timer at the moment a reviewer first opens a flagged item from the internal crew-briefing tool. The developer who wrote it assumes that unopened items aren't yet on the clock.

That timer starts too late for Enterprise Frontier Safeguards (EFS), a beta feature on Claude Models on Google Cloud (Anthropic managed). With EFS, Anthropic Human Review is always off and the customer's own team reviews Safety Cases. There are 7 days to respond, and they begin when Anthropic sends the Safety Case. A case that sits unnoticed for three days has already used three of the seven. The team needs to monitor its storage bucket, and the ticket deadline should be computed from the send time rather than the first view.